**I already have an Admin API key. That should be enough to update a service account's workspace role, right?**

No. The Claude API's Update Service Account Workspace Member endpoint (`POST /v1/organizations/workspaces/{workspace_id}/service_accounts/{service_account_id}`) does not accept Admin API keys. It needs an OAuth access token with the `org:admin` scope, and there are two ways to get one. The first is to log in with this command:

```bash
ant auth login --scope org:admin
```

The second is a workload identity federation (WIF) rule. Whichever route you take, pass the resulting token as a Bearer token in the `Authorization` header when you change the role.